**The report-builder gotchas file**

`small-business/skills/report-builder/reference/gotchas.md` is a reference file for the report-builder skill in Anthropic's Small Business plugin, kept in the GitHub repository anthropics/knowledge-work-plugins. It lists failure modes that produce "a report that looks right and is quietly wrong." The file calls these the dangerous ones, and gives the reason: small business owners forward such reports to banks, boards and accountants. Each entry explains why the failure matters and contrasts a bad approach with a good one.